**Making a portfolio represent real work**

For a portfolio to represent its owner authentically, the builder has to know that person's career. Before asking Claude for the site, a person gathers a PDF resume, a PDF describing three to five of their strongest projects in detail, and anything else that records accomplishments worth showing. Uploading these files supplies the professional background that Claude needs as context for the page.